The operations manager at a family-run kitchenware business watches the budget closely. Her colleague wants to try a Claude plugin to raise sales in their Cafe24 (카페24) online mall, and she noticed that its description mentions another product by name. She asks whether using the plugin means they must adopt that product as well.

The plugin is "카페24 매출·전환율 개선 스킬 - Automations.app", a set of 10 Korean-language skills made by Automations.app for improving the sales and conversion rate of Cafe24 malls. The other product is Poptin (팝틴). The Claude marketplace listing addresses her question in one sentence: "팝틴은 필요한 경우에만 선택 사항으로 안내합니다." In English, this says that Poptin is suggested only when it is needed, and then as an optional choice. By the listing's account, a Poptin suggestion is something she may accept or decline.